Before a cost search on a ski-resort snow-report writer, the developer drafts a one-page plan: quality floor, list of Claude model tiers, list of effort levels. One line is still missing.

The plan for a model × effort staircase walk should say outright that it assumes quality rises with model tier when effort is held fixed. That assumption carries the method, because the walk skips cells on the strength of it instead of testing the whole grid. It held in every measured pair, but a particular workload could bend it. Where it bends, the walk mis-prunes, meaning it throws out the wrong cells. The registered confirm, the confirmation check registered as part of the search, exists partly to catch that case. The developer adds the assumption to the plan and keeps the confirm in it.